**Q: I opened the `report.html` from my Claude API skill eval and there are no graphs, and the conversations are only links. Is something misconfigured?**

That output matches `build-report-lite.mjs`, the report builder that is always extracted with the skill. It produces a single static `report.html` containing the per-variant summary, a sortable per-case table (primary metric per variant, split, tags, prompt), and a link to each trace file, which holds the transcript of a case. It inlines no transcripts and draws no charts, so you read a conversation by opening its trace link. Trend charts and click-through transcripts belong to the full viewer, `build-report.mjs`, which is not extracted with the skill and is usually absent.